**Mid-conversation, I need the Claude model taking over to use a terser style than the previous one. How, without invalidating earlier thinking?**

Append a `role: "system"` message to `messages` and leave the top-level `system` prompt alone. Word it so that it says these instructions replace the last model's. Because you are adding to the history, earlier thinking blocks remain valid. The same technique covers anything else that has to change partway through.

One exception applies. Inside a tool loop, Claude Sonnet 5.5 can ignore such messages. If your route switches models there, write every model's instructions into the shared `system` prompt, each labeled with the model it is for. Also check that the target model accepts mid-conversation system messages at all; Claude Sonnet 5 does not.